**Q: Am I right that OpenRush lets Claude read my Google Ads data as well as Search Console and Analytics?**

Yes. According to the OpenRush listing in the Claude marketplace, Claude connected to OpenRush can read all three Google products: your Google Search Console, Google Analytics and Google Ads. The listing says Claude reads them "for real clicks, sources, positions, spend, and conversions." That puts your own traffic and advertising figures alongside the plugin's other data, which the listing describes as real ranking data from live Google search results pages and a full search index.